# What arrives when you leave the content setting untouched

Set up OpenTelemetry tracing for the Claude API without choosing a content mode, and your observability platform receives spans with no prompts and no model responses. You do get status, timing, identifiers, and token counts for each request. Wording you authored travels too, including MCP server names plus agent and tool names and descriptions. This default behavior is the Metadata only mode, identified as `metadata_only` when configuring the Anthropic SDK.